Witnesses, document custodians, interrogatories and requests for admission (RFAs) are the four things Claude is asked to identify when a civil element chart is framed for the discovery phase. The question is put for every element of the claim whose state is `gap` or `needs-discovery`, so the weak rows of the chart turn into specific discovery needs. The instruction belongs to the phase-aware framing step of `/claim-chart`, a litigation skill in Anthropic's claude-for-legal repository.